An earlier Claude Code conversation can be picked up again in the background, without a terminal attached. From Claude Code v2.1.257 onward, it either keeps its original ID and occupies a single row in agent view (the research-preview `claude agents` screen), or a copy begins under a fresh ID and a `note:` line gives the reason that continuing in place wasn't possible. The command needs the conversation's full session ID:

```bash
claude --resume <full-session-id> --bg "<prompt>"
```

The flags involved are `--resume` and `--bg`.